Whether an iOS app joins a Zoom meeting as an attendee or starts one as host, the signature it uses is supplied by the backend: short-lived in the join flow, role-aware in the start flow. The SDK secret must never be placed in the app bundle. Keeping it out is one of three guardrails that the Zoom plugin's iOS Join/Start Pattern sets for Meeting SDK apps in the anthropics/knowledge-work-plugins repository.